**Q: I assumed the fetched page text would stream in as deltas, so my handler only looks at those and never sees it. How does the Claude web fetch tool deliver its result in a stream?**

Look at `content_block_start` events. In a streamed Messages API response, the result arrives there as a `web_fetch_tool_result` block:

```sse
event: content_block_start
data: {"type": "content_block_start", "index": 2, "content_block": {"type": "web_fetch_tool_result", "tool_use_id": "srvtoolu_xyz789", "content": {"type": "web_fetch_result", "url": "https://example.com/article", "content": {"type": "document", "source": {"type": "text", "media_type": "text/plain", "data": "Article content..."}}}}}
```

The `tool_use_id` equals the `id` of the earlier `server_tool_use` block that started the fetch, which lets you pair call and result. The block's `content` is a `web_fetch_result` holding the `url` and a `document` block. In this example the document's `source` has `"type": "text"` and `"media_type": "text/plain"`, with the page text in `data`.